Session transcripts in Claude Managed Agents stay stored until someone deletes them, since a session is a resource that keeps state. Those transcripts are what a dream, the memory-curation job in research preview on the Claude API, reads alongside a memory store. On zero data retention (ZDR), the status of dreams is "not eligible," and only self-hosted Managed Agents under Legacy ZDR fall outside that rule.